**Certificates** on a Claude Enterprise MCP tunnel's page lists the certificate authorities (CAs) to check after a setup token is revoked, because revocation doesn't remove a CA that the token added. Once for each token, print the CA fingerprint of every install, including stopped ones and any that share a cluster or host. An Owner compares those fingerprints with the list. An added host uses its first host's CA, and a forward proxy's CA isn't expected among them.